To see which way an MCP tunnel client in Claude Enterprise reaches Anthropic, for instance after adding a forward proxy, a Docker Compose operator changes to the deployment directory and executes the client binary inside `tunnel-client`, pointing it at `/etc/tunnel-client/config.yaml`. The subcommand that reports the connection is `doctor`:

```bash
docker compose exec tunnel-client /tunnel-client doctor --config /etc/tunnel-client/config.yaml
```